App Attest authentication comes with a condition on where requests go: the app must send them to the Claude API at `api.anthropic.com`. App Attest is the method in which an iOS or macOS installation proves through Apple's service that it is a genuine build and receives a short-lived access token from Anthropic. An app that sends its requests anywhere else can't authenticate this way.